A risk analyst at a trading firm must explain to a committee why one large wallet seems connected to sudden moves in a lending protocol. A single balance check will not do, because the committee will challenge his reasoning.

The Allium plugin for Claude has a component for this kind of question, allium-investigation. Its description in the Claude marketplace says it investigates an onchain entity, protocol, market or wallet question with Allium, onchain meaning recorded on a blockchain. The description also sets when it applies: "Use when the task needs a defensible analytical answer rather than a one-off lookup." The analyst's task fits that condition, since he needs a conclusion he can defend. A quick check of one number would fall outside what allium-investigation is meant for.